**Decision guide: blocking finding, nit or nothing in Anthropic Terraform provider reviews**

REVIEW.md in anthropics/terraform-provider-anthropic gives reviewers a way to grade compatibility effects.

**1. Is anything worse off?** Treat the base branch as released, and compare a provider built from the head with one built from the base. If written configurations, state recorded under the old provider, or what an apply did works worse, the change is breaking.

**2. Is it on the not-breaking list?** These are not breaks:

- additions: a resource, data source, optional argument, computed attribute or accepted value;
- widened validation, required made optional, or replacement relaxed to an update;
- a deprecation that keeps the behaviour, or behaviour reachable only through something new;
- a fix for what failed for everyone, though one that only moves the error earlier is judged under the first allowed case;
- changes confined to `docs/` (which `scripts/generate-docs` renders from the schema descriptions), `examples/`, tests, CI, `tools/`, `scripts/`, message wording or debug logs.

**3. Is it a mild case?** Leave a nit instead of staying silent. Two examples are a new default that makes every resource plan one update and `UseStateForUnknown` dropped from a computed attribute.

**4. Does one of the two allowed cases cover it?** They are the only exceptions for a break.

**5. Otherwise, block.** File one finding per break at the highest severity available (Important, fix before merge), never a nit, regardless of version number or apparent intent.

**6. Was the break declared?** A `!` in the title or a `BREAKING CHANGE:` note changes nothing, since users pay the same cost. The finding stays and spells out the compatible alternative. Shipping anyway is the maintainers' call, which review keeps from becoming the easy path.